A date picker on a solar installer's internal tool lets staff choose any period for viewing the Claude usage of its quote-writing assistant. The developer needs validation rules that match what the beta Usage and Cost Analytics API (`GET /v1/organizations/analytics/usage` and `/cost`) accepts.

The start maps to `starting_at`, which every request must have, on or after 2026-01-01 and within the last 456 days. The end maps to `ending_at`, which is mandatory whenever `time_bucket_width` (`1m`, `1h` or `1d`) is set. A chart by day, hour or minute therefore always sends both.

One request covers 31 days at most, and just 24 hours when the buckets are `1m`. When someone picks 75 days, the tool sends three requests, for example 31, 31 and 13 days, and joins the results. A two-day minute view needs two requests.